**Q: What typically went wrong when circuit board reference designs were auto-generated?**

Anthropic's December 12, 2025 article about its collaboration with Diode Computers named three common failure modes in this task, which involves turning a chip's documentation into a schematic of the chip and its supporting parts:

- Missing nuances from the datasheet about how circuits should be configured.
- Misinterpreting reference schematic images.
- Misunderstanding or misusing Zener, the domain-specific language that Diode develops for describing printed circuit board schematics.

The first two failures concern reading the chip's documentation, in text and in pictures. The third concerns writing the result in Diode's language.